Ingrid is writing the messages that her veterinary-records platform shows staff when a call made for a clinic fails. For one HTTP 403 failure about charging a clinic, she searches the response for a cause she can display and finds none.

The error code she has met is `user_profile_not_billable`. The Claude API returns it with HTTP status 403 when the request's user profile, the record registered for an end customer such as the clinic, cannot be billed. The response gives no more specific error code and does not say what the reason is. Its `details` carry the same `error_code: "user_profile_not_billable"`.

Ingrid's message can state that the clinic's profile cannot be billed, and it should not name a cause. Her code should check the error code and not only the status, since `user_profile_billing_not_authorized` also uses HTTP status 403.